A remote session record from the Claude Enterprise Compliance API may show an owner ID with no email beside it. That happens when the owner has stopped being a member of any organization the key can read, in which case `email_address` is `null`. The record is still user-owned, and because a session cannot have both a user and an agent as owner, `agent_id` is `null`, as is `started_by_user`. The owner's `id` and `email_address` sit together in the `user` object.